The Default Attack Surface Reduction stage of Anthropic's Claude Security plugin tells Claude how to learn what a target's default configuration actually enables: determine it from the code that sets the defaults. Changelogs and docs are not to be trusted for this purpose. The stage's reason is that "not enabled by default" in a changelog is a statement of configuration intent, not of reachability.